**I've shipped tool use on the Messages API for a while. Is there an equivalent in Claude Managed Agents, or am I limited to the built-in stuff?**

There is an equivalent, called custom tools. They are analogous to the user-defined client tools you know from the Messages API, and the division of labor is the same. You specify which operations are available and what they return. Claude determines when to call them and how.

An inventory lookup is a typical case: you define the operation and its result, and Claude chooses the point in a task at which to request it. Custom tools are separate from built-in tools such as `bash` and `read`, and tools from an MCP server normally come in through the MCP connector. Managed Agents is in beta and needs the `managed-agents-2026-04-01` header.